**Q: I went through the memory layout in Anthropic's productivity plugin, and it looks like my preferences live only in CLAUDE.md, with nothing under memory/. Am I reading that correctly?**

Yes. The plugin's memory-management skill stores all of a user's preferences in the Preferences section of `CLAUDE.md`, the working-memory file, and lists no counterpart for them in the `memory/` directory. People, terms and projects are handled differently: `CLAUDE.md` holds a selection of those, and `memory/` holds the full storage.

The skill's sample `CLAUDE.md` shows what the section looks like:

```markdown
## Preferences
- 25-min meetings with buffers
- Async-first, Slack over email
- No meetings Friday afternoons
```

When you ask Claude to remember a preference, the skill directs it to add the item there.